**Q: I see an ID starting with `slir_` under `auto_raise` in my `anthropic_effective_spend_limits` data. Is that the increase request that got this limit raised?**

Yes. In the Anthropic Terraform provider's `anthropic_effective_spend_limits` data source, `items.auto_raise.spend_limit_increase_request_id` is a read-only string holding a tagged ID of the form `slir_...`. It identifies the spend-limit increase request whose automatic approval set the limit. You will find it only on rows where `auto_raise` is not `null`, which requires that the row's `source` is the member's own per-user limit (type `user`) and that this limit has an automatic raise.